**Worked Example: Splitting a 325-Character Document by Size in Python**

Suppose a Retrieval Augmented Generation (RAG) pipeline built on the Claude API needs to break a 325-character document into chunks, the pieces that are later retrieved and inserted into prompts. Size-based chunking is the simplest method available: divide the text into strings of equal length. It is easy to implement and accepts any type of document.

**First attempt: equal pieces.** Three chunks of roughly 108 characters each cover the document, but the cuts fall wherever the count lands. The first chunk might end in "signific" with "ant" opening the second, and "Software Engineeri" might be parted from "ng". Three weaknesses are typical of this method: words are cut off mid-sentence, chunks lose important context from the text around them, and a section header can end up apart from its content.

**Second attempt: overlap.** Letting each chunk carry some characters from its neighbors addresses these problems, giving better context and helping words and sentences stay complete.

```python
def chunk_by_char(text, chunk_size=150, chunk_overlap=20):
    chunks = []
    start_idx = 0
    while start_idx < len(text):
        end_idx = min(start_idx + chunk_size, len(text))
        chunk_text = text[start_idx:end_idx]
        chunks.append(chunk_text)
        start_idx = (
            end_idx - chunk_overlap if end_idx < len(text) else len(text)
        )
    return chunks
```

With the defaults of 150 characters per chunk and 20 characters of overlap, the 325-character document yields `text[0:150]`, `text[130:280]` and `text[260:325]`. Each new chunk starts 20 characters before the previous one ended, so a short word severed at index 150 can appear whole in the second chunk. The loop stops once a chunk reaches the end of the text.